A graphic designer who already relies on Claude for writing client emails and small scripts assumes it will be just as dependable when it operates her screen. She is deciding which tasks to hand over first.

Anthropic advises caution. It says computer use in Claude Cowork and Claude Code, where Claude controls the mouse, keyboard and screen, is still early compared to Claude's ability to code or interact with text. Claude can make mistakes, and although Anthropic continues to improve its safeguards, it says threats are constantly evolving. Its recommendation is to start with apps the user trusts and not to work with sensitive data. For the same reason, some apps are off-limits by default. The designer would do best to begin with familiar, trusted apps and keep sensitive data out of those sessions.